**Q: I run Claude Code inside WSL and keep getting an "Unable to connect to API" error. Oddly, a curl request to the API host goes through. Is there anything specific to WSL that I should look at?**

Yes, check your DNS resolver configuration. On Linux and WSL, open `/etc/resolv.conf` and see whether it lists a nameserver that can't be reached. WSL is especially prone to this because it can inherit a broken resolver from the host machine.

This check is meant for the situation you describe: `curl -I https://api.anthropic.com` succeeds while Claude Code still can't connect. In that case the cause is usually something between the Claude Code runtime and the network rather than the network itself, and an unreachable nameserver is one such cause.